All results from one Claude turn travel back together in one `user` message, and a turn that yields none means the task is treated as complete. Before that decision, Claude's reply is saved as an `assistant` message and its actions are run in order by an application helper. Anthropic's simplified Python SDK example for the computer use toolset (`computer_toolset_20260801`, the sole entry in `TOOLS`) implements this as `sampling_loop`:

```python
def sampling_loop(model: str, messages: list[MessageParam], max_iterations: int = 10):
    for _ in range(max_iterations):
        response = client.messages.create(
            model=model, max_tokens=4096, messages=messages, tools=TOOLS
        )
        messages.append({"role": "assistant", "content": response.content})
        tool_results = process_tool_calls(response)
        if not tool_results:
            return messages
        messages.append({"role": "user", "content": tool_results})
    return messages
```